For a museum's exhibit-planning tool, the curator wants to see only what the assistant says, line by line in the console. The developer has a stream full of status changes and tool calls and needs to pick out the words.

In Claude Managed Agents (beta, header `managed-agents-2026-04-01`), an agent's replies arrive on the session event stream as `agent.message` events. Each one has a `content` list of blocks, and the client prints `block.text` for every block whose `type` is `"text"`. In the Python SDK, where `stream` comes from `client.beta.sessions.events.stream(session_id)`:

```python
for event in stream:
    match event.type:
        case "agent.message":
            for block in event.content:
                if block.type == "text":
                    print(block.text)
```

The outer check on `event.type` skips the other events, and the inner check on `block.type` limits the output to text blocks.